**How a self-hosted server rejects an invalid credential**

Creating a credential that gives an agent's sandbox a placeholder instead of a secret, known as an environment variable credential, is subject to extra rules when the Claude Managed Agents server is self-hosted. The server adds those rules itself and refuses any request that violates one. For example, omitting `injection_location` or listing a host that is missing from `egress.allowed_hostnames` breaks a rule. To find what to correct, read the response: it is a `400` error, and it identifies the field at fault.